Boosting a post, duplicating an ad set or capping spend in Meta Ads (Facebook, Instagram) can be done from Claude through Windsor.ai for Paid Media. Its marketplace listing also covers creating campaigns, ad sets and ads in image, video and click-to-message formats; editing targeting, bids, schedules, ad copy, images and buttons; setting budgets; and pausing or enabling. Newly created campaigns, ad sets and ads begin as drafts or paused, and Claude seeks confirmation for every change.